A batch job and a chat app can share a Claude model on Microsoft Foundry while having their rate limits or configurations managed separately. The approach is to create two deployments of that model, each with its own name. Each application then chooses its deployment per request: whatever name was given at creation, for instance `my-claude-deployment`, goes into the `model` parameter of the API call.